How small can a working demo be? A science museum's exhibit programmer wants a Python prototype in which visitors watch Claude hand an arithmetic problem to a function, with every step scrolling by as it happens.

The Anthropic Python SDK's tool runner (beta) does the job in a few lines. It runs the tool when Claude requests it and sends the follow-up request itself; `stream=True` turns each turn into a stream of events.

```python
client = anthropic.Anthropic()
# calculate_sum is a tool defined with @beta_tool
runner = client.beta.messages.tool_runner(
    model="claude-opus-5-6",
    max_tokens=1024,
    tools=[calculate_sum],
    messages=[{"role": "user", "content": "What is 15 + 27?"}],
    stream=True,
)

for message_stream in runner:
    for event in message_stream:
        print("event:", event)
    print("message:", message_stream.get_final_message())

print(runner.until_done())
```

Placement matters. `message_stream.get_final_message()` sits after the inner loop and gives that turn's accumulated message. `runner.until_done()` sits after the outer loop, once all turns have been iterated.